Enterprise Frontier Safeguards (EFS) reaches all models in a Claude Platform workspace from the moment it takes effect there. Every request is included, whether it goes to one of Claude's most capable models, such as Claude Fable 5.2, or to a model with no data retention requirement. EFS is a beta form of Zero Data Retention. Its coverage is of Messages API requests, and it leaves out data that platform features store for their own use, such as code execution containers, Files API uploads, Batch API results and Claude Managed Agents sessions.